Thinking block clearing counts what it removed in turns, while tool result clearing counts in tool uses, and both also report a token figure. A parser for Claude API context editing (beta) responses therefore checks an entry's `type` to know which count to read. For `clear_thinking_20251015` the count is `cleared_thinking_turns`, and for `clear_tool_uses_20250919` it is `cleared_tool_uses`. Both kinds of entry include `cleared_input_tokens`, and both appear in the response's `context_management.applied_edits` array.